Runners check in with a marathon-coaching app once a week, and some ask to explore an alternative plan without losing the original. On each check-in, the app regenerates its prompt from current templates.

With a Claude model that has preserved thinking, such as Claude Sonnet 5.5, reopening a conversation involves no special call. It is simply the next request, and `system`, `tools`, and the earlier `messages` must carry the same values as before. The app therefore has to save precisely what it sent to the Claude API and what came back, then replay that instead of rebuilding it.

For the alternative plan, a fork, the shared history stays as it was. The branch's instruction goes in the first new user message of the fork, or in a system message placed after that user message.